**Pairing session: two engineers read the subagent settings of an orchestration mode**

Mira and Tomas had Anthropic's single-file Python example for the Claude API open. It builds an orchestration mode, a session switch under which `claude-opus-5-6`, running at effort `xhigh`, is told to hand substantive tasks to parallel subagents through a tool called Workflow.

```python
BASH_TIMEOUT_SECONDS = 60
TOOL_RESULT_MAX_CHARS = 8000
MAX_CONCURRENT = 10
DOC_TEST_MODE = bool(os.environ.get("DOC_TEST_MODE"))
MAX_TOTAL_SUBTASKS = 2 if DOC_TEST_MODE else 200
MAX_SUBAGENT_TURNS = 1 if DOC_TEST_MODE else 15
MAX_MAIN_TURNS = 1 if DOC_TEST_MODE else 30
```

"Why are there two caps on fan-out?" Tomas asked. Mira answered that they measure different things. `MAX_TOTAL_SUBTASKS` is how many subtasks the model may queue in one Workflow call, and `MAX_CONCURRENT` is how many subagents are running at a given moment. A plan of 40 subtasks is within the limit of 200, and it proceeds with at most 10 active at a time. She added that the PHP port is sequential and pays no attention to `MAX_CONCURRENT`.

Tomas mentioned that his trial had ended after one turn. Mira suggested looking for `DOC_TEST_MODE` in his environment. An automated docs harness sets it to check that the file compiles and completes quickly, and it should stay unset for real use. Without it, the limits are 15 turns per subagent and 30 for the main loop.

He then asked how results come back. Subagents are given a `report_findings` tool, she said, so their output arrives as structured JSON instead of prose.

"And where do shell commands execute?" Locally, Mira replied, through the Anthropic-defined `bash_20250124` tool, with a 60-second timeout. Tool results are bounded at 8000 characters, and a separate constant, `REQUEST_TIMEOUT_SECONDS = 600`, sets the request timeout.